A scholarship-matching site stores one field per job called "latest partial answer." When Claude's web search is interrupted twice, the third request carries only the second fragment. The early findings vanish, and some requests fail with a 400.

Those fragments are `pause_turn` responses, which the Claude API might return when a long turn with server tools such as web search is paused. A continuation response holds only new content; it does not repeat what the earlier paused response contained. Every paused response therefore has to remain in `messages`, in the order received. A request that leaves out an earlier one loses that work and can return a 400 error.

The site should store a list. After two pauses, the third request's `messages` holds the student's question, the first paused response, and then the second paused response, with the same tools as the original request.